A creative director at an advertising agency was given extra rights to manage the company's brand styles at claude.ai/design. When she tries to make a style she built in Artifacts the company standard, those rights have no effect.

Her permission is Claude Design Admin, and it applies only to the standalone Claude Design app. There, Enterprise plans can reserve three actions for users in custom roles with the permission set to "Can manage": publishing a design system (a reusable set of colors, fonts, and components) across the organization, setting the organization default, and permanently deleting a design system.

The permission doesn't let anyone share, set as default, or delete a design system created in Artifacts. To share her Artifacts design system with everyone and make it the default, she needs an organization Owner or Primary Owner.